`inference.provider` tells a self-hosted Claude Managed Agents server where to send its model calls. Its environment variable is `CMA_INFERENCE__PROVIDER`. Five values are accepted: `anthropic`, `bedrock`, `vertex`, `foundry`, and `gateway`. When the setting is absent, the server uses `anthropic`. Many other inference settings apply only to certain values. For example, `inference.model_fallback` works only with `anthropic`, and `inference.project_id` works only with `vertex`.